The reg-gap-analysis skill in the ai-governance-legal plugin of Anthropic's claude-for-legal repository tells Claude to end with a next-steps decision tree, following `## Outputs` in CLAUDE.md. Claude is to customize the options to what the skill just produced. Five default branches exist: draft the X, escalate, get more facts, watch and wait, and something else. The skill calls them "a starting point, not a lock-in," and the lawyer picks the option.